**Something odd: I canceled a dream in Claude Managed Agents, logged its token usage, and a moment later the number was higher. Did the cancel not work?**

The cancel worked. A dream, the research-preview job that curates a memory store from past sessions, switches to `canceled` immediately. In-flight work still has to wind down, though, so the `usage` fields might keep changing for a few seconds. For the final count, keep retrieving the dream until `usage` stabilizes. One way in the Python SDK is to compare consecutive reads:

```python
client.beta.dreams.cancel(dream.id)
previous = None
while True:
    dream = client.beta.dreams.retrieve(dream.id)
    if dream.usage == previous:
        break
    previous = dream.usage
    time.sleep(10)
```

A loop that watches only `status` would exit too early for this purpose.